An engineer named Hana also handles early sales at her startup, and she spends her day in Claude Code. She wants to look up leads from Apollo.io there and needs the exact steps to set that up.

Installing the Apollo plugin in Claude Code takes three steps. First, Hana adds the plugin's marketplace:

```
/plugin marketplace add apolloio/apollo-mcp-plugin
```

Second, she installs the plugin from it:

```
/plugin install apollo@apollo-plugin-marketplace
```

The two commands use different names: the marketplace is added as `apolloio/apollo-mcp-plugin`, while the install command refers to `apollo-plugin-marketplace`. Third, she restarts Claude Code. The restart ensures that the Apollo MCP Server, the Apollo.io-built server that powers the plugin, starts correctly. After installation she still has to authenticate with her Apollo account.